When Claude Code reports a failed connection to a remote Model Context Protocol (MCP) server and doesn't fall back to OAuth, the server may have rejected the `Authorization` header you set. The token might be invalid for that MCP endpoint. A `${VAR}` reference might also read as empty, as happens with credential variables like `ANTHROPIC_AUTH_TOKEN` in a remote server's headers. Deleting the header lets you use the OAuth flow. All of these fixes belong in the server's `headers` or `headersHelper` configuration.